**Pull request description: temporary cap raise for responders (Python SDK)**

*What this adds.* A function for our Claude Enterprise organization that lifts a responder's spend cap through the Spend Limits API when an incident opens, so the responder has room to work. The cap is rolled back after the incident closes. The caller must first confirm with our incident management system that the incident ID is live and that the member is assigned to it.

*Order of operations.* The current cap is read and saved before anything is written, because the rollback depends on that saved value.

```python
client = anthropic.Anthropic()

rows = client.beta.organization.spend_limits.effective.list(
    user_ids=["user_01AbCdEfGh"], period=["monthly"]
)
for row in rows:
    if row.scope.type == "user":
        cap = row.amount or "unlimited"
        print(f"{row.scope.user_id}: {row.period_to_date_spend} of {cap}")

raised = client.beta.organization.spend_limits.set(
    scope={"type": "user", "user_id": "user_01AbCdEfGh"},
    amount="500000",
    period="monthly",
)
print(raised.id, raised.amount)
```

*Notes for reviewers.*

- The two spellings of `period` are intentional. `effective.list` filters by a list, `["monthly"]`, and `set` expects the bare string `"monthly"`.
- The loop handles rows whose `scope.type` is `"user"` and logs the user ID, the spend so far, and the cap. A null `amount` means the member has no cap, which is why the log falls back to `"unlimited"`.
- `set` names the member through the `scope` dictionary. Its `amount` is a string in minor units, so `"500000"` in cents is 5,000.00. The returned object gives us the spend limit's `id` and `amount`.
- Both methods live under `client.beta`. They need an Enterprise Admin API key carrying `read:spend_limits` for the read and `write:spend_limits` for the write.